**Finding the Claude Code session behind a pull request**

Given only a pull request link, a developer can locate the Claude Code session that created it. This works with links from Bitbucket, GitLab, GitHub Enterprise and GitHub, and it became possible on April 28, 2026 with release 2.1.122. The method is to copy the pull request's URL and paste it into the search box of the `/resume` command.